**Which method reads a thinking block?**

*My Ruby loop calls `.text` on everything in the response, and it crashed once I started experimenting with thinking on Claude Opus 5.6. What's the right pattern, request included?*

Thinking blocks are read with `block.thinking`; `.text` is only for text blocks and raises NoMethodError on anything else. In the Anthropic Ruby SDK, request adaptive thinking with `thinking: { type: "adaptive" }`, then branch on each block's Symbol type:

```ruby
message = client.messages.create(
  model: :"claude-opus-5-6",
  max_tokens: 16000,
  thinking: { type: "adaptive" },
  messages: [{ role: "user", content: "Solve: 84 * 319" }]
)

message.content.each do |block|
  case block.type
  when :thinking then puts "Thinking: #{block.thinking}"
  when :text then puts "Response: #{block.text}"
  end
end
```

The `case` sends `:thinking` and `:text` entries to their own accessors.